**We already run a rules-based scanner in CI. I assume Claude Security is the same pattern matching with an AI label on it?**

It works differently. Claude Security, a beta capability for Enterprise plans, scans a codebase holistically: it builds an understanding of how the pieces of your code fit together. It traces data flows from one file to another, and also across the repositories that you have grouped into the same project. Because it follows data through several components, it can identify complex, multi-component vulnerabilities and bugs that traditional rules-based scanners cannot detect. If your application is split over several repositories, putting them in one Claude Security project lets the trace cross the boundaries between them.